An IT administrator at a game studio limited Claude Desktop to one project directory on a shared Linux server. She's surprised when a developer's laptop holds a conversation quoting a file from a different directory on that server.

The limit she set is `allowedWorkspaceFolders`, and the developer used `/resume`, which continues a Claude Code session saved on an SSH host in Claude Desktop on Amazon Bedrock. The list applies to the folder that the user picks: sessions can't be listed or selected in a folder whose real location on the host is outside the list, or in any folder if the list is empty.

A session that ran in a terminal isn't bound by `allowedWorkspaceFolders`. File contents from elsewhere on the host can therefore sit inside its conversation, and selecting that session copies the whole conversation to the device.